**Claude was running a database migration on my server when Claude Desktop showed `Lost connection to Claude Code on <host>`. Is Continue here anyway safe? Or should I SSH in and resume from there?**

Check the migration before doing anything else. This card means that Claude Desktop can't tell whether Claude Code's work on the remote machine is still in progress. If you select **Continue here anyway**, Claude Code can repeat that work. For anything that must not run twice, first look on the remote machine to see whether it has finished.

Logging in to check is the right move, but don't run `claude --resume` for that conversation on the remote machine, because its Claude Code process may still be running. If the card keeps appearing, get Desktop's logs.